**Q: Every night we start a fresh session for our log-triage agent, and every night it rediscovers the same harmless warnings. It's the same agent, so why doesn't it build up knowledge?**

Reusing the agent doesn't carry knowledge forward. By default, a Claude Managed Agents session can't see what the agent learned in earlier sessions.

The feature for this is a memory store, currently in public beta: a collection of small text documents, scoped to your workspace, that outlives any one session. Create a store once and list it in `resources[]` for each nightly session. Notes that the agent writes about known warnings on Monday are then available to Tuesday's session. Keep credentials, API keys and tokens out of those notes, since memories are returned verbatim to later sessions.